**Round-trip time in the Test connection result**

The round-trip time is a figure that **Test connection** displays on success in Claude Enterprise Inference hooks, alongside the allow or deny verdict. Anthropic measures it for that one test request to the AI security server. The request runs on a new connection, so the connection handshake is part of the number. It is a single measurement, not an average over several requests.